**Has Anthropic actually measured what happens when you pre-load an agent's tool results and send it as one batch request?**

Yes, in a worked example in the Anthropic cookbook. A tool loop was flattened into a single Claude API batch request by fetching its inputs in advance, and that version ran at roughly half the cost of the interactive configuration. The saving came with two drawbacks. Its pass rate held less firmly than the interactive run's, since flattening changes how the model reasons. Prompt-cache hits are also only best-effort when batch requests run concurrently. The figure comes from one workload and is directional, so measure cost and pass rate together on your own tasks before adopting the design.